`file`, `github_repository` and `memory_store` are session resource types in Claude Managed Agents (beta), and the type decides when attachment is allowed. The first two can be added to a session that already exists:

```
POST /v1/sessions/{session_id}/resources
```

Self-hosted environments are the exception and reject both types. A `memory_store` attaches only at the moment the session is created, so this endpoint does not add one later.